One missed customer costs far more than one wasted qualification, and on that reasoning Anthropic's Small Business plugin counts a genuinely ambiguous email as an inquiry. The clearer cases are sorted by subject: a sender who lays out their own problem and asks whether the owner can help is making an inquiry, while a sender who describes their own product is pitching. Pitches get handled and are never surfaced. This rule belongs to the plugin's inbox-manager skill.